**Finding which part of an agent's request costs the most**

From 606 tokens to 47,905: that was the growth between the first and the 37th request of a one-call-per-response agent loop in a September 2026 Claude Academy demo on claude-sonnet-5. The first request held only the tool definitions, system prompt and question, and the later one also held 36 earlier tool results. Results may differ on newer models. To run the same comparison on your own agent, log the token count of each Claude Messages API response, which is the `usage.input_tokens` field. In Python:

```python
resp = client.messages.create(...)
print(resp.usage.input_tokens, "input tokens")
```